A university's grant accounting system imports quarterly Claude costs and expects one grant number per research project. The import fails on a soil study that arrives three times: once with an old grant number, once with a new one, and once with none.

The data comes from a report grouped by project and project tag in the Usage and Cost Analytics API, currently in beta under the header `analytics-usage-cost-2026-08-24`. When rows share a project ID and differ in tag value, someone set, changed, or removed that project's value during the reported range. The report gives a row to every value that has usage or cost, and this is expected.

For the soil study, the grant tag was edited during the quarter. The importer should identify records by project ID and tag value together, and accept several rows for one project.